**What value errors should my tests cover?**

*Writing negative tests for our Claude Compliance API wrapper. Parameter names are right; I want the typical bad-value responses.*

Three cases are common, and each returns a 400 `invalid_request_error`:

```text
limit: Input should be less than or equal to 1000
created_at.gte: Input should be a valid datetime or date, invalid character in year
activity_types[].0: Input is not one of the permitted values.
```

The first is a `limit` above the endpoint's maximum. The number belongs to that endpoint, and each list endpoint has its own range. The second is a `created_at.*` or `updated_at.*` value that can't be parsed as a date or timestamp. The third is an unsupported activity type. Every message starts with the parameter name, adds the element's position for an array, then states the failed constraint.